Facilitators of the MCP Financial Services Interest Group (FSIG) invite agenda suggestions ahead of each meeting. They do so in a thread in the `#financial-services-ig` channel on the MCP Contributors Discord, and anyone can reply with topics or questions. This Discord-first agenda workflow follows the approaches used by two other Model Context Protocol (MCP) interest groups, the Security IG and the Authorization IG.